A protein engineer in a discovery group has one target domain with a publicly available structure. She wants a set of small, newly designed proteins that might bind it, checked well enough to bring to her team's design review.

The `binder-gauntlet` skill is built for that job. It is published in Anthropic's `anthropics/life-sciences` GitHub marketplace for Claude Code, where skills are domain-specific workflows that extend Claude's expertise. Its purpose is to design and check de novo miniprotein binders, meaning binders of 50 to 120 residues designed from scratch. The skill adds validation and developability checks, and these steer which designs are selected while the run is in progress. The Binder Gauntlet guide starts from a single target domain with a public structure and ends at a shortlist of binder designs that is ready for design review.